Flyers for a neighborhood animal shelter keep coming out in slightly different greens and mismatched typefaces, depending on which volunteer made them. The volunteer lead also lacks good background photos and has no budget to buy any.

The Orshot connector gives Claude two relevant abilities. The first is the brand kit, which holds the user's colors, fonts, images, videos and audio and keeps everything on brand. With the shelter's green and its typeface in the kit, designs have one shared reference.

The second is stock media: Claude can pull free stock photos and video straight into Orshot designs. The lead sets up the shelter's brand kit, then asks Claude to build a flyer that follows it and to add a suitable free stock photo. The connector's tools include `orshot_add_brand_color` for brand colors.